Before pitching a story on a restaurant chain's growth in one city, a business reporter wants to know whether any data exists on that chain, that city, or a measure of its sales. She knows only the names. With the Carbon Arc MCP Server, listed in the Claude marketplace, names are enough to begin: one of its core functions, according to Carbon Arc's listing, is searching for companies, locations and metrics by name. She can look up the chain as a company, the city as a location, and the measure she cares about as a metric. One condition applies. The search is based on available data, so what she finds depends on what Carbon Arc has available.